**Can a shared, built-in or installed skill be published in Claude?**

A skill that a colleague shared with you can't be published to your Claude Team or Enterprise organization. The same restriction applies to the built-in skills from Anthropic, such as the ones for Excel, Word, PowerPoint and PDF files, and to skills you installed from your organization's library. For these skills, which you didn't create yourself, the restriction explains a missing "Publish to org" button.